If a teammate posts an instruction under a task Claude is running in Slack and then removes it, Claude still has the text it read and is never told about the removal. The session's transcript retains the message too. Taking the instruction back requires a new reply stating the change, because in Claude Tag a deleted reply does not reach Claude at all.